**Q: What triggers this 400 from the Claude API?**

```text
output_config.effort 'max' is not supported when thinking is disabled on this model. Use effort 'high' or below, or enable thinking.
```

Your request asked for `max` effort and also had thinking turned off. The quoted level is whatever you sent, so it reads either `xhigh` or `max`. The message comes from Claude Opus 5, Claude Sonnet 5.5, and Claude Haiku 5.5, which accept nothing above `high` once thinking is off. It arrives as an `invalid_request_error`.

Check two fields. If `thinking` is `{"type": "disabled"}`, or `{"type": "between_tools"}` on Claude Sonnet 5.5, either set `output_config.effort` to `high` or lower, or switch to adaptive thinking. The message's "enable thinking" refers to adaptive thinking, which you get by omitting `thinking` or sending `{"type": "adaptive"}`.